`system.message` events start out off for any model newer than the release of your self-hosted Claude Managed Agents server. This default is the same under every `inference.provider` value: `anthropic`, `bedrock`, `vertex`, `foundry` and `gateway`. Don't enable them without first checking `system_message_supported`, a setting that belongs to model entries in the server's configuration.